Sofia is writing the code that checks Claude's credentials when it calls her company's service from Slack. She copied a verifier from an older project. It accepts a long list of signing algorithms and throws an error whenever a token carries a field it hasn't seen before.

Her service is a gateway under Federated agent access in Claude Tag, and the credential is Claude's identity token. Two rules shape the verifier. Identity tokens are signed with ES256 only, so that is the one signing algorithm her code needs to accept. Verifiers must also ignore claims, the fields inside the token, that they don't recognize.

Sofia should trim the algorithm list to ES256 and remove the error on unfamiliar claims, so the verifier passes over them. Each token lasts 10 minutes, and it doesn't name the person who asked Claude.